Claude Tag read-only mode has three rules for manual channel changes. Setting a channel up in claude.ai's administrative settings is refused. Removing a channel from Claude Tag is refused too, unless the channel has a setting that stops the Claude Tag API from removing it. Deleting a channel in Slack is allowed, and doing so also removes the channel from Claude Tag. The Claude Tag API is in beta and available only to Claude Enterprise organizations.